Two IDs are involved in detaching a resource from a Claude Managed Agents session, and their positions are easy to swap. The resource's ID comes first, with no keyword, while the session's ID follows under the `session_id:` keyword. The Ruby SDK method with this signature is `client.beta.sessions.resources.delete`. This example attaches an uploaded file and then detaches it:

```ruby
resource = client.beta.sessions.resources.add(session.id, type: "file", file_id: file.id)
client.beta.sessions.resources.delete(resource.id, session_id: session.id)
```